**Where to find Delete for a Claude Code cloud session**

The **Delete** option for a Claude Code cloud session at claude.ai/code sits in a **⋯** menu, and three routes lead to it. In the sidebar, hover over the session, open its **⋯** menu, and select **Delete**. Inside an open session, use the **⋯** menu beside the session title. In the archived sessions list, hover over the archived session and open its **⋯** menu. Whichever route you take, the deletion can't be undone.